**Saving time when you are not present**

Chatting with an AI requires a person to steer each step, which limits the time saved to the periods when that person is present. Delegating an entire workflow, and checking that its output is trustworthy, is the alternative. Scientists who practice this come away with a weekly field-reporting agent and a tested skill that performs some of their work in their own manner. AI Fluency for Scientists (beta) on Claude Academy teaches it as "Learn to work agentically."